Single-Cell RNA QC and scvi-tools are two of the analysis skills in Anthropic's bio-research plugin. Single-Cell RNA QC performs quality control for scRNA-seq (single-cell RNA sequencing) data and uses MAD-based filtering. The scvi-tools skill provides deep learning for single-cell omics, with scVI, scANVI, totalVI and PeakVI among the methods named for it. Both appear in the skill table of the plugin's `start` skill.